An engineer at a fitness app company runs `/code-review` locally in Claude Code and is denied by company policy. He is puzzled, since hosted Code Review (research preview) runs on the same GitHub repository's pull requests without any such check.

The distinction comes from Inference hooks, the Claude Enterprise feature that sends governed requests to the organization's AI security server for an allow or deny verdict. Model calls that Anthropic-run features make themselves aren't governed, while user-driven work around them is. These four activities are governed:

- a review run locally with `/code-review` in Claude Code
- a session that a user opens to fix a Claude Security finding, although the hosted scans (beta) are not governed
- the Claude Security plugin in Claude Code
- whatever a user types or uploads when creating a smart report

His local review is the first case, so the server's rules apply.